**Tool count of the Adobe Customer Journey Analytics plugin**

The Adobe Customer Journey Analytics plugin for Claude lists 24 tools on its Claude marketplace page. Every tool name begins with one of six prefixes: `describe_`, `find_`, `run_`, `search_`, `list_` or `upsert_`. One name from each group shows the pattern:

```
describe_Metric
find_Segments
run_Report
search_Dimension_Items
list_SimilarTo
upsert_Project
```